**Running your own skill on demand in the Claude Agent SDK**

To run a skill you authored at a moment you choose, put its name after a slash in the prompt of a Claude Agent SDK session, as in `/security-check`. The name is already on the command surface and is dispatched the same way as a built-in. Claude can invoke that skill as well unless you say otherwise, and the skill's frontmatter is where either your access or Claude's gets restricted. Skills that accept this direct dispatch are called user-invocable skills.